While auditing usage for a recipe-planning app, a developer spots one more model request than expected on the helper agent that checks grocery prices. The main agent also seems to hear nothing until the helper has finished entirely.

Both observations fit how subagents behave in Claude Managed Agents (beta, header `managed-agents-2026-04-01`) with async tools. A subagent, which works on its own thread, can read a script's output and then wait without replying to the primary thread. The server can remind it to reply, once, and that reminder adds a model request.

The silence has a separate cause. A subagent's final reply is held until the subagent's turn ends. If the main agent needs early prices to start drafting a meal plan, the route is a message: a subagent can send one to the primary thread before its turn is over.